**Same 463 problems for Claude Fable 5.2, Claude Fable 5.1 and Claude Opus 5.5, so it's a fully controlled comparison, right?**

Only the problem set is matched. In Anthropic's SWE-bench Pro coding comparisons, Claude Fable 5.2 was graded in containers with no network access, whereas the Claude Fable 5.1 and Claude Opus 5.5 figures beside it were graded with network access. The grading setup therefore differs between the models.

Claude Opus 5.5 wasn't run again for this comparison either. Its numbers are the existing September 2026 runs recounted over the 463 problems: two runs at `medium` effort, two at `high` and one at `xhigh`. Mention the grading difference whenever you quote a gap between Claude Fable 5.2 and either model.